**Q:** We finished turning Claude Tag off by default in Slack, so I told my manager that nobody can reach Claude in a private one-on-one message anymore. Was I right?

**A:** That claim goes too far. The procedure for turning Claude Tag off by default doesn't cover one-to-one direct messages. It does turn Claude off in group direct messages, which may be where the mix-up came from.

To limit one-to-one direct messages, or the shared channels of a Slack Enterprise Grid, follow "Limit Claude Tag to specific channels" in the Claude Tag documentation: https://claude.com/docs/claude-tag/admins/restrict-access#limit-claude-tag-to-specific-channels. If part of your rollout is scripted, note that the Claude Tag API is in beta and available to Claude Enterprise organizations only.